A media company's audit script asks for a plugin's version history and gets only 20 entries. The developer tries adding a page number of her own, assuming that the lists are numbered.

List endpoints in the Plugins API for Claude Enterprise organizations use an opaque cursor, a string that only the server interprets. The first request returns up to `limit` rows plus `next_page`. She passes that value unchanged as the `page` parameter on the next request and repeats until `next_page` is `null`. The cursor must not be parsed, modified, or constructed by hand.

The 20 entries reflect the default `limit`. Its minimum is 1. Its maximum is 100 for plugins, installation settings, and shares, and 1,000 for versions and marketplaces. For `GET /v1/organizations/plugins/{plugin_id}/versions`, she can raise `limit` as far as 1,000. Every list is ordered newest first, so her first page held the latest versions.